**Q: I'm about to write a parser to pull JSON out of my agent's free-text replies. Is there a built-in way in the Claude Agent SDK for TypeScript? Separately, does the SDK work with Microsoft Foundry?**

There is a built-in way, called structured outputs. Version 0.1.45 of the Claude Agent SDK for TypeScript added the feature, which lets an agent return validated JSON matching a schema that you supply. That fits your need more directly than extracting JSON from prose.

The answer on Microsoft Foundry is also yes, and the version number is the same: 0.1.45 added support for it. A project pinned to an earlier release has to upgrade to 0.1.45 or later to get either capability.